A newspaper's bug-filing agent must rehearse against a practice account before touching the live one. Both accounts, `acme-sandbox` and `acme-prod`, sit behind one issue-tracker MCP URL.

Workload authorization grants in Claude Managed Agents (beta, available by request) handle this with one `wag` credential per account, each in a separate vault. The `aud_tenant` field names the account on the authorization server. This `ant` CLI command creates the sandbox credential:

```bash
ant beta:vaults:credentials create \
  --vault-id vlt_011CZkZDLs7fYzm1hXNPeRjv \
  --display-name Sandbox \
  --auth '{type: wag, mcp_server_url: "https://mcp.example.com/mcp", aud_tenant: "acme-sandbox"}'
```

The developer repeats it with a second vault's ID and `acme-prod`. Passing `auth` through the `--auth` flag matters because some `ant` releases silently drop `scope` from standard input. A session uses one credential for each server URL, so rehearsal sessions reference only the sandbox vault and live sessions reference only the production vault.